The Canto Risk Bot is an agent at the digital asset management company Canto that assesses churn risk. According to CEO Wain Kellum in Anthropic's customer story, it uses Claude to pull together signals like product usage, support tickets, customer calls, and external intent data into an AI-scored assessment on the Salesforce renewal opportunity. When an account manager confirms the risk, a tailored mitigation plan with owners and escalations kicks off. The account manager's feedback trains the bot until it is accurate enough to automate that confirmation.